**Runnable by the proxy's account, not editable by it**

On a VM, the account that runs Claude Code's self-hosted Agent Proxy should be able to execute its request hook (the `request` file) but not modify it. Mode 755 with `root:root` ownership achieves that, applied both to the file and to its folder; `/etc/agent-proxy/hooks` is an example of such a folder. The proxy also has to be told where to look, which on a VM is done in its systemd service file by adding the environment variable `SELF_HOSTED_AGENT_PROXY_HOOKS_DIR`.